Access to protected Claude data returns after you re-enable a disabled key or give Anthropic its access back, but the interval isn't erased. Any request that failed while the key was off stays failed, with no retry, and retention periods kept running the whole time. In the terms of customer-managed encryption keys (CMEK), where the key lives in your key management service, this recovery is the transition from Unavailable to In use.